Netlify Enterprise includes five backend capabilities as built-in features, according to its Claude Marketplace listing: serverless functions, edge functions, forms, identity and data storage. The listing presents these under the heading "Add backend capabilities without infrastructure" and says they allow Claude-generated apps to work end to end on day one.